# How to Wire a Chat Panel with Zoom Video SDK for Web Events

These steps follow the events reference in the Zoom plugin for Claude, a partner-built plugin in anthropics/knowledge-work-plugins.

**Step 1: Listen for incoming messages.** Subscribe to `chat-on-message`, which fires when a chat message is received.

```typescript
client.on('chat-on-message', (payload: {
  id: string;
  message: string;
  sender: { userId: number; name: string; avatar?: string };
  receiver: { userId: number; name: string } | 'everyone';
  timestamp: number;
  isPrivate: boolean;
}) => {});
```

Check the shape of `receiver` before reading from it, because it is either an object with `userId` and `name` or the string `'everyone'`. The sender's `avatar` may be absent.

**Step 2: Track the chat privilege.** Subscribe to `chat-privilege-change`. Whenever the privilege changes, the handler receives `{ chatPrivilege: ChatPrivilege }`.

**Step 3: Show upload progress.** During a file upload, `chat-file-upload-progress` reports `fileName`, `fileSize`, `progress`, a `status` of type `ChatFileUploadStatus`, and the `receiverId`. A `retryToken` string is optional.

**Step 4: Show download progress.** During a download, `chat-file-download-progress` reports `fileName`, `fileSize` and `progress` again, with a `status` of type `ChatFileDownloadStatus`. It adds `fileUrl` and `senderId`. The `fileBlob` field, a `Blob`, is optional, so test for it first.

```typescript
client.on('chat-file-download-progress', (payload) => {
  if (payload.fileBlob) {
    // the Blob is present
  }
});
```

**Step 5: Unregister when done.** Keep a reference to each handler and remove it with `client.off('event-name', handler)`.